# Worked example: one user's token windows in Claude Desktop on 3P

An administrator of Claude Desktop on 3P (third-party mode) applies these managed-configuration values:

| Key | Value |
| - | - |
| `inferenceMaxTokensPerWindow` | 2000000 |
| `inferenceTokenWindowHours` | 24 |
| `inferenceTokenWarningPercent` | unset |

The first key ("Max tokens per window", 1 or more, no limit when unset) caps a user's input and output tokens. The second ("Token cap window", 1 to 720) gives the window's length in hours. Both date from version 1.2581.0, and the cap has no effect unless the window is set too. The third ("Token limit warning", 1 to 100, since 4.29.0) falls back to 75 and works only because the other two are set.

Dana's previous window has ended, and she next uses the app on Monday at 14:00. Her window runs until Tuesday at 14:00, not until midnight. The warning point is 75 percent of 2,000,000, or 1,500,000 tokens. Cached tokens add nothing to her count, which is why the cap is not a limit on the bill.

Suppose she stands at 1,400,000 and starts one long request that uses 600,000 more. Usage is counted when Claude finishes a reply, so she can reach the limit without having seen the warning. Had the administrator chosen 100, the only warning would come at the limit in any case.

On Tuesday at 14:00 the count resets to zero. If Dana does not use the app again until Wednesday at 09:00, her next window starts then. Her second laptop can carry its own separate count throughout.